**Order Management for Etsy: What the Plugin Contains**

Order Management for Etsy is a plugin listed in the Claude marketplace on claude.com. It lets people who sell on Etsy handle their orders in chat. Its listing names five jobs: seeing what to ship first, making a packing list, checking personalization before the item is made, adding tracking numbers, and answering the buyer question "where is my order". The listing also sets a condition on one of these jobs, telling sellers: "You approve every tracking number before it is sent."

The plugin has two kinds of parts. The first is a connector named Makebox, which connects to mcp.makebox.ai. The second is a set of skills, each of which is a named task with a description of when it should be used. There are six of them:

- add-tracking
- check-personalization
- month-summary
- orders-to-ship
- packing-list
- where-is-my-order

Five of these skills correspond to the five jobs in the plugin's opening description. The remaining one, month-summary, covers reporting. It sums up a seller's Etsy orders for a month, giving the number of orders, the items, the order value, the top products, the options and the countries. According to the listing, month-summary is intended for a seller who wants an order report, who asks what sold best, or who compares two months.